**I heard that Claude Opus 5.6 rejects assistant text that the developer wrote. Does that mean I can't seed a test conversation with a made-up earlier reply?**

You can still seed it. What Claude Opus 5.6 rejects, with a 400 error, is a prefill, which is an `assistant` message placed last in `messages`. An `assistant` message that you wrote yourself is fine anywhere earlier. This Messages API request through the `ant` CLI is valid because a `user` message comes last:

```bash
ant messages create <<'YAML'
model: claude-opus-5-6
max_tokens: 1024
messages:
  - role: user
    content: Hello, Claude
  - role: assistant
    content: Hello!
  - role: user
    content: Can you describe LLMs to me?
YAML
```

Delete the final `user` entry and "Hello!" would become a prefill.